**Odd one: a customer's `programs.efs.status` says `active`, but `cmek` under it says `inactive`. Is the data inconsistent?**

That combination is valid. In Enterprise Frontier Safeguards (EFS), a feature can become `inactive` while the overall `programs.efs.status` (`Programs.Efs.Status` in C# and Go) stays `active`. The overall value alone doesn't show that every feature is available, so check the specific feature too.

This Python helper takes the `programs.efs` object, parsed as a dict from `GET /v1/user_profiles/{id}`:

```python
def inactive_features(efs):
    return [
        name
        for name, feature in efs["features"].items()
        if feature["status"] == "inactive"
    ]
```

For your customer it would include `cmek`, the feature that lets their traffic use an encryption key that you or the customer holds.